The link step for Enterprise Frontier Safeguards (EFS, in beta) connects a company's internal organization, used by staff for Claude, to the organization carrying customers' traffic. Three actions taken beforehand can each block that link: opening the Verification Portal (https://portal.anthropic.com) with the internal organization, accepting terms with it, and requesting zero data retention (ZDR) for it. All three should be avoided until the organization is linked.